An open-source maintainer, Fatima, earlier signed one pull request up for ongoing automated reviews. The contributor is now pushing a string of small work-in-progress commits, and she wants to end that arrangement without setting off one more review in the process.

Her pull request has an `@claude review always` subscription with Code Review. Claude Code 2.1.307 added a way to end it:

```
@claude review stop
```

The command ends the subscription on that pull request and does not start a new review. The words `off` and `pause` are accepted in place of `stop`, so either of these does the same thing:

```
@claude review off
@claude review pause
```